**Q: I sign in to Claude Code through our Enterprise Admin Console. I assumed that setting `ANTHROPIC_BASE_URL` myself would give me voice mode and my claude.ai connectors, but they're off. Is something broken?**

Nothing is broken; setting that variable doesn't turn them on. Claude Code 2.1.359 (January 5, 2027) changed three features to be off under an Enterprise Admin Console sign-in: cloud sessions, voice mode and claude.ai connectors. They are off even when you set `ANTHROPIC_BASE_URL` yourself.

The deciding condition is the type of sign-in. As long as Claude Code is signed in through the Enterprise Admin Console, your own `ANTHROPIC_BASE_URL` value does not bring back any of the three, so expect cloud sessions to be unavailable too.